**A three-item check before sending a request without an SDK**

Without an SDK, the caller of a Claude Managed Agents endpoint (beta) assembles the headers by hand and has three questions to answer. Who is calling? An API key answers that, sent either as `Authorization: Bearer <key>` or in `x-api-key`. Which API version? That is `anthropic-version`, for example `2026-10-21`. Which beta? That is `anthropic-beta`, which Managed Agents endpoints require on top of the other two. The example below suits an agent or session request; a memory store request swaps in `agent-memory-2026-07-22`.

```
Authorization: Bearer <key>
anthropic-version: 2026-10-21
anthropic-beta: managed-agents-2026-04-01
```